**Q: A colleague told me Anthropic claimed savings as high as 90% from prompt caching with Claude. Did they really say that?**

Yes. When it announced prompt caching, the feature that caches frequently used context between API calls, Anthropic said it reduced costs by up to 90% and latency by up to 85% for long prompts. Both numbers are upper bounds, stated as "up to," and both were given for long prompts specifically. Anthropic paired the savings with a second benefit: customers could give Claude more background knowledge and more example outputs while still getting those reductions. The announcement covered the public beta for Claude 3.5 Sonnet, Claude 3 Opus and Claude 3 Haiku.